The `data` array in a Compliance API Activity Feed response holds one activity per element. For a Security posture activity, whose type is `org_security_control_attestation_updated`, the element includes `id`, `type`, `created_at`, `organization_id`, `organization_uuid`, `actor`, `control`, `action` and `status`. An example element follows.

```json
{
  "id": "activity_01Hq7ZtYc4Vb2NmKx8RsPd3W",
  "type": "org_security_control_attestation_updated",
  "created_at": "2026-10-20T15:04:00.220114Z",
  "organization_id": "org_01JuY4bkwkH1x4PodBJaWmh2",
  "organization_uuid": "91012d09-e48b-438e-a489-1bebfd8fa6f9",
  "actor": {
    "type": "user_actor",
    "email_address": "priya@example.com",
    "user_id": "user_01WxYzAbCdEfGhJkMnPqRsTu",
    "ip_address": "192.0.2.34",
    "user_agent": "Mozilla/5.0..."
  },
  "control": "directory_sync_enabled",
  "action": "attested",
  "status": "accepted_risk"
}
```